# From 2 to 17: the staircase of accepted advisors

In the Claude advisor tool (beta header `advisor-tool-2026-03-01`), an executor model carries out a request and can consult an advisor model mid-generation. Every executor has a fixed set of advisors that it accepts, and the sets form a staircase: each row below keeps everything above it and adds a few model IDs.

| Executor | Advisors | Added at this step |
| --- | --- | --- |
| Claude Fable 5.2, Mythos 5.2 | 2 | `claude-mythos-5-2`, `claude-fable-5-2` |
| Claude Fable 5.1, Mythos 5.1 | 4 | `claude-mythos-5-1`, `claude-fable-5-1` |
| Claude Fable 5, Mythos 5, Opus 5.6, Opus 5.5, Opus 5 | 9 | `claude-mythos-5`, `claude-fable-5`, `claude-opus-5-6`, `claude-opus-5-5`, `claude-opus-5` |
| Claude Sonnet 5.6 | 10 | `claude-sonnet-5-6` |
| Claude Sonnet 5.5 | 11 | `claude-sonnet-5-5` |
| Claude Opus 4.8, Opus 4.7 | 13 | `claude-opus-4-8`, `claude-opus-4-7` |
| Claude Sonnet 5, Haiku 5.5 | 15 | `claude-sonnet-5`, `claude-haiku-5-5` |
| Claude Opus 4.6 | 16 | `claude-opus-4-6` |
| Claude Sonnet 4.6 | 17 | `claude-sonnet-4-6` |

To read the table, find the executor's row. Its valid advisors are the IDs in that row and in all higher rows.

The third step is the largest. Opus models first appear there, which means that Fable 5 and Mythos 5 executors can consult Opus 5.6, 5.5 or 5, while the 5.1 and 5.2 executors above them have no Opus option.

Two single steps follow. Sonnet 5.6 extends the nine advisors of Opus 5.6 with itself, and Sonnet 5.5 extends those ten with itself.

The bottom rows repeat that pattern. Opus 4.6 inherits all fifteen advisors of Sonnet 5 and Haiku 5.5, and Sonnet 4.6 inherits the sixteen of Opus 4.6. Claude Haiku 4.5 accepts the same 17 advisors as Sonnet 4.6.